**Q: Pressing Up in the empty message box used to bring back what I last typed in Claude Desktop. Now it jumps to the conversation. What's the shortcut?**

Use Cmd+Up on a Mac, or Ctrl+Up on Windows and Linux. If you use JAWS, press Insert+3 first and then the shortcut.

The keys changed in Claude Desktop v6.28899.2 (2026-11-19) for third-party deployments. In Chat and Cowork, the Up arrow in an empty message box began moving focus to the last message, and Cmd+Up (Ctrl+Up on Windows and Linux) became the way to bring back the last prompt.